**One query builder, several naming styles**

A small team is writing a reusable connector that feeds a data warehouse from Claude Platform's Compliance API. They want one function to format every filter and need to know which spelling goes where.

The Compliance API names its query parameters this way:

- Range filters, which bound a value from above or below, use dot notation, such as `created_at.gte`.
- Array filters, which take several values, end in `[]`, such as `activity_types[]`.
- Pagination uses `after_id`, `before_id`, or `page`, depending on the endpoint.

The Safety Cases API departs from the first rule: its range filters are written with brackets, such as `updated_at[gte]`.

The connector therefore needs a bracket style for Safety Cases range filters and a per-endpoint choice of pagination parameter. A name that an endpoint does not define is rejected with HTTP 400 `invalid_request_error`.